**Enforced controls alongside Claude Tag instructions**

An enforced control is a restriction applied outside the conversation with Claude, such as branch protection for merges. It matters in Claude Tag, which is Claude in Slack, because instructions about which decisions to bring back steer Claude but don't restrict it from deciding on its own. When a decision must come back to a person, write the instruction into the task and put an enforced control in place as well.